Every outbound route in an event-ticketing startup's API proxy carries a short descriptive label. A developer is adding routes for a new agent that answers organizers while a slow seating-layout tool runs, and she is unsure which paths should get the data handling note.

The agent uses async tools in Claude Managed Agents, a beta feature that keeps the conversation going during tool calls. Its data handling status applies to three endpoints:

```text
/v1/agents
/v1/sessions
/v1/environments
```

All three get the same note. They are not eligible for HIPAA, which holds for every Managed Agents sub-feature. They are also not eligible for zero data retention (ZDR), except for self-hosted Managed Agents under Legacy ZDR. Labeling only `/v1/sessions` would be incomplete, even though async tools are switched on when a session is created, because `/v1/agents` and `/v1/environments` are covered too.